**Messages the researcher never typed**

An oceanography institute built a viewer for its scientists' Claude Science desktop conversations. One scientist's transcript contains extra exchanges that she does not recognize. A colleague's transcript looks clean, but he has additional entries in the list.

Both patterns are expected in the Compliance API's local session endpoints, which serve Claude Enterprise organizations (coverage of some products is in beta). Claude Science does background work of its own, such as naming the conversation, and the session list can include that work as separate sessions. On newer app versions, the background work includes the reviewer and delegation tracks. On older app versions, some of it appears instead as extra messages inside the conversation's own transcript.

For sessions whose `product_surface` is `claude_science`, the viewer should allow for both layouts and assume neither that every session nor that every message came from a person's direct request.